**Code review: a weekly developer-activity digest from the Claude Compliance API**

The change under review builds a digest from the compliance activity feed. The draft request was:

```http
GET /v1/compliance/activities?activity_types[]=platform_skill_version_created&activity_types[]=platform_plugin_directory_submission_created&activity_types[]=platform_webhook_endpoint_updated&exclude_activity_types[]=platform_message_batch_deleted
```

**Blocking.** `activity_types[]` cannot be combined with `exclude_activity_types[]`. Drop the exclusion. The batch type may deserve a place in the digest anyway: `platform_message_batch_deleted` means that `DELETE /v1/messages/batches/{message_batch_id}` removed a Message Batch along with its results.

**Skills are half covered.** The draft sees versions created through `POST /v1/skills/{skill_id}/versions`. Add `platform_skill_version_deleted` for `DELETE /v1/skills/{skill_id}/versions/{version}`, and `platform_skill_version_content_downloaded` for downloads of a version's content through the Skills API.

**Plugin wording.** The digest should not describe these entries as published plugins. A plugin directory submission is a request to have a plugin listed in the public plugin directory. Add `platform_plugin_directory_submission_updated` and `platform_plugin_directory_submission_deleted` so that later edits and deletions appear.

**Webhooks.** Secret rotation has its own type, `platform_webhook_endpoint_secret_updated`, and it matters because the earlier signing secret stopped being valid at once. New and removed endpoints are also missing.

The suggested list of types, in plain Python:

```python
ACTIVITY_TYPES = [
    "platform_skill_version_created",
    "platform_skill_version_deleted",
    "platform_skill_version_content_downloaded",
    "platform_plugin_directory_submission_created",
    "platform_plugin_directory_submission_updated",
    "platform_plugin_directory_submission_deleted",
    "platform_webhook_endpoint_created",
    "platform_webhook_endpoint_updated",
    "platform_webhook_endpoint_secret_updated",
    "platform_webhook_endpoint_deleted",
    "platform_message_batch_deleted",
]
```